**Look-alike pairs: close neighbors that Claude Enterprise CMEK treats differently**

With a customer-managed encryption key (CMEK), a Claude Enterprise organization encrypts data under a key it controls. Similar-sounding items can land on opposite sides.

**Claude in Chrome and computer access.** The first lets Claude use a member's browser. It's encrypted with your key, and its setting sits under **Organization settings** in claude.ai at claude.ai/admin-settings/browser-extension. The second lets Claude use a member's computer in cloud runs of scheduled tasks and in chats on the web or in the mobile apps. It's off and can't be turned on, although the setting has no say over Claude Desktop chats on that computer.

**Claude Design in a conversation and Claude Design at claude.ai/design.** Content in conversations and the **Artifacts** tab uses your key. Data from the standalone app, now retired, might not.

**A skill in chat and a connector's skill list.** Chat content, skills and plugins included, is under your key. If an owner turns on skills from connectors, Anthropic caches each connector's list of skills under Anthropic's key. The cache holds frontmatter such as each skill's name and description, along with file paths, sizes, and hashes.

**An attestation's comments and the attestation.** On Security posture attestations, your key encrypts the comments only.

Other items need no such distinction. Chat attachments and project attachments are both covered. So are Cowork in Claude Desktop, Office agents including Claude for Outlook, and Claude Science (beta), and backups and snapshots inherit the key.